A secondhand-clothing marketplace has Claude Sonnet 5.6 fill in color, size and category for each new listing. The job is simple, yet the usage logs show plenty of thinking tokens. A teammate proposes pasting in a generic paragraph telling the model to skip deliberation.

For Claude Sonnet 5.6 there is a recommended order. Begin with the `effort` parameter, which guides how deeply Claude thinks, and set it to `low`. Run a sample of listings and look at how much thinking remains.

Prompting comes second. If the model should think still less, add the prompt that Anthropic tested specifically on Claude Sonnet 5.6. The best control differs between models, so wording written with another model in mind is not the place to start. Keep in mind that `effort` does not guarantee a token count; only `max_tokens` sets a hard cap on output.